Without payout data from the connector, a month-end close can still match Shopify orders to revenue. Matching payouts to the bank then depends on the owner: an exported Shopify payout report fills the gap, and otherwise that leg is recorded as not reconciled for the month. Claude must state which path was taken. Anthropic's Small Business plugin sets this fallback in its month-end-prep skill for a payout read that fails because the connector's scopes leave out Shopify Payments.